**Q: Building a dropdown for an internal tool that adds people to Claude Platform workspaces. What values go in it?**

There are four workspace roles:

- `workspace_user`
- `workspace_developer`
- `workspace_admin`
- `workspace_billing`

Each name starts with `workspace_`, which tells it apart from the organization roles. In a Claude Console organization, the organization-level roles are `user`, `claude_code_user`, `developer`, `billing` and `admin`, and they form a separate list. If your tool also sets organization roles through the Admin API (the organization-management API under `/v1/organizations/*`), give those a second dropdown instead of mixing the lists. There is no workspace counterpart to `claude_code_user`. One platform limit matters for this tool: workspace member endpoints are unavailable on Claude Platform on AWS.